**Q: I'm new to this and mostly worried about our emails. Does the OneSignal connector for Claude have anything for checking how much we send or how our email is doing?**

It does. The OneSignal MCP server, which the Claude marketplace lists as a connector to OneSignal's customer engagement platform, has six tools whose names concern sending volume, email, and provider metrics. For volume and warm-up there are `check_send_volume` and `get_active_warm_up_schedules`. The email tools are `get_email_domains` and `get_email_reputation`. Provider metrics come through `get_provider_metrics` and `get_provider_metrics_timeseries`. More broadly, the marketplace listing says AI agents using the server can troubleshoot delivery and engagement issues.